**Screenshot or mock in an html-plan plan**

An author illustrating an interface in an html-plan page chooses by asking whether that interface has been built. According to the plugin's blocks reference, UI that does not exist yet is drawn as a mock, using real HTML in a `doc-mock` element. UI that already exists is shown with a screenshot instead. The element for the screenshot case is `doc-shot`, written for example as `doc-shot src="before.png"`, and it is the counterpart of `doc-mock` for an image file.